When a Slack user asks Claude to do something in a channel, the cost comes out of the organization's usage balance, and no individual's Claude seat pays for it. This is how Claude Tag bills channel work. The spend views in claude.ai follow the same unit: an admin looking there finds Claude Tag spend listed per channel, with no per-user view. Slack users can even work with Claude in channels without holding a Claude seat at all.